**Managing H.323/SIP devices through Zoom's REST API**

To list, create, update or delete H.323/SIP devices, a Zoom integration calls paths under `/h323/devices` at `https://api.zoom.us/v2`. Listing uses `GET /h323/devices`, whose operation ID is `deviceList`, and adding a device uses `POST /h323/devices`, which is `deviceCreate`. Changing a device means `PATCH /h323/devices/{deviceId}` (`deviceUpdate`), while removing one means `DELETE /h323/devices/{deviceId}` (`deviceDelete`). The Zoom plugin's REST API reference for the Zoom Meetings API, kept at `partner-built/zoom-plugin/skills/rest-api/references/meetings.md` in anthropics/knowledge-work-plugins, groups these four endpoints under the tag H323 Devices.